**Q: My reviewer signed off yesterday, so Claude Approvals is settled for good, right? I pushed one more change this morning and now the status looks different.**

The result isn't fixed once someone approves. Claude Approvals evaluates a GitHub pull request after events such as a push or an approval, and the title of the **Claude Approvals** check, meaning the status text beside its name, can change at the next evaluation. Your morning push is the likely cause: after a push that changes the diff, earlier approvals can stop counting. Read the check's title again to see the current status. If it's now waiting on human review, ask for the approval that the title describes.